# Troubleshooting: an authenticated `$.http.fetch` request fails in a Claude Code mod

**Symptom.** A Claude Code mod calls `$.http.fetch(url, init)` from the mods API with an `Authorization` header, and the request fails although the credential looks correct.

**Look at the result first.** The method works over `http` or `https` and resolves, once the body has been read, to `{ status, ok, headers, text }`. This hook, for a `/check` command already registered in a `session.start` hook, shows the status for a URL typed after the command:

```javascript
on('command.run', { command: 'check' }, async ($, e) => {
  const res = await $.http.fetch(e.args)
  return { text: 'status ' + res.status + ', ok: ' + res.ok }
})
```

**Cause 1: a redirect to another origin.** `$.http.fetch` follows up to five redirects. When one leads to a different origin, only four of the request headers that the mod set survive: `accept`, `accept-language`, `content-type`, and `user-agent`. All others are dropped, `Authorization` included, so the final server never sees the credential. Requesting the final URL directly avoids that redirect.

**Cause 2: how the token is read.** If the credential comes from an environment variable, the mod reads it with `get` in the `$.env` namespace, which also has `set`. Write the variable's name as a string literal in the call, not as a value assembled at run time.

**Cause 3: another mod.** File, process, network, and most other mods API calls are also events, in the way that `$.fs.read` raises `fs.read`. A mod earlier in the chain of hooks can observe the request, rewrite it, or refuse it, so check which other mods are loaded.

**An alternative route.** When the service is already connected as an MCP server, `$.mcp` has a `call` method that calls one of its tools.